A veterinary clinic's booking app runs on Go, and its developer needs one function that sends a question to Claude and hands back the answer. In the Claude API Go SDK, that job belongs to `client.Messages.New`. It accepts two arguments: a context, such as `context.Background()`, and an `anthropic.MessageNewParams` struct describing the request. It returns two values, the response and an error.

A basic request fills in three fields of the struct: `Model`, `MaxTokens` and `Messages`.

```go
client := anthropic.NewClient()

response, err := client.Messages.New(context.Background(), anthropic.MessageNewParams{
    Model:     "claude-opus-5-6",
    MaxTokens: 16000,
    Messages: []anthropic.MessageParam{
        anthropic.NewUserMessage(anthropic.NewTextBlock("Draft a reminder for a puppy's vaccination visit.")),
    },
})
if err != nil {
    log.Fatal(err)
}
```

Here `Model` names Claude Opus 5.6 by its id, and `Messages` carries the clinic's single user turn. The reply then sits in `response.Content` as a series of blocks.